An engineering director at an online furniture store has been asked to add an assistant that helps customers shop. Before she assigns the work, she wants one reading that covers design, speed and operations.

"A guide to the anatomy of effective commerce agents" was written for readers in her position. It is an Anthropic article on the Claude Platform, written by Ali Shazal and Matthew Koen and dated September 2, 2026. Its audience is engineers and engineering leaders building commerce agents or other consumer-facing agents.

The article has three parts. Part 1 covers the architecture, which the authors say a team decides once. Part 2 covers latency and cost. Part 3 covers production: memory, safety, evals, and scaling the work across an organization. She can read Part 1 before any design review and pass Parts 2 and 3 to the people who own performance and launch.